**Four headers and four body fields for a raw HTTP call with a backup model**

Giving Claude Fable 5.2 a backup model over raw HTTP takes a POST to `https://api.anthropic.com/v1/messages` with four headers and, in this example, four body fields. The headers set the content type, the API key, the API version and the beta feature. The body holds `model`, `max_tokens`, `messages` and the array that names the backup for policy declines, which is the beta `fallbacks` parameter.

```bash
response=$(curl -s https://api.anthropic.com/v1/messages \
  -H "Content-Type: application/json" \
  -H "x-api-key: $ANTHROPIC_API_KEY" \
  -H "anthropic-version: 2026-10-21" \
  -H "anthropic-beta: server-side-fallback-2026-07-01" \
  -d '{
    "model": "claude-fable-5-2",
    "max_tokens": 16000,
    "fallbacks": [{"model": "claude-opus-4-8"}],
    "messages": [{"role": "user", "content": "Hello"}]
  }')
```